An IT administrator at a marketing agency tests the automatic connection between Claude and a scheduling product, and it fails. The signed token is fine, but her account has no seat in the scheduling product. Kofi, the product's backend developer, needs the failure to tell her so.

Enterprise Managed Auth, which connects users on Claude Team and Enterprise plans to a connector without individual consent screens, has a defined error for this case. When the authorization server rejects a valid identity assertion (the signed JWT Claude presents) because the user isn't a member of the customer's workspace or has no seat in it, it returns `access_denied`, following ID-JAG section 4.4.3. The rule is the same for Claude-issued and identity provider-issued assertions.

Kofi also names the cause in `error_description`, because administrators see that text when they test the connection.